A front-end developer, Aisha, gets a complaint that a visitor who doesn't use a mouse could not finish a library's reservation form, and another that the phone buttons are too tiny to hit. She wants concrete targets to test against. The Operable heading in the WCAG 2.1 AA quick reference of the accessibility-review skill supplies four. The skill is part of the Design plugin in Anthropic's knowledge-work-plugins repository.

As the skill lists them, 2.1.1 requires that all functionality is available via keyboard, 2.4.3 requires a logical focus order, and 2.4.7 requires a visible focus indicator. Those three address the first complaint: every control must be usable with keys, reached in a sensible order, with the current position shown. For the second complaint, the skill lists 2.5.5, a touch target of at least 44x44 CSS pixels.